**What the SDK's types do and don't enforce**

`@anthropic-ai/sdk`, the Anthropic TypeScript SDK, is typed to give convenient access to the documented Claude API. Those types don't confine the library to what is documented: undocumented endpoints, request parameters and response properties can all still be used. While your program runs, the SDK performs no check that a request matches its type. Responses are treated in a similar way, since extra properties that the API returns are neither validated nor stripped out.